**Q: I'm new to evals. My Claude app's score on the cases I study keeps climbing each round, but the score on the set-aside cases doesn't follow. Should I bring that up in my write-up?**

Yes, explicitly. The cases you study are your train set, and the set-aside cases are your test set. When the per-round table of an eval hill-climb (iteratively improving a Claude-powered app against a fixed eval) puts train and test scores side by side, the two columns trace the generalization-gap trajectory: how far the gains on cases you read run ahead of gains on cases you didn't.

If the columns diverge round over round, as yours do, the final report should say so in words. Don't leave readers to spot the pattern in the table themselves.